**Sending one document to an agent many times**

Suppose the same report has to be read by an agent in several sessions on your self-hosted Claude Managed Agents server. Uploading it each time is unnecessary: a client uploads it once, and each later message names the file by ID. The feature behind this is the Files API, a preview on self-hosted servers. It is also the right choice for images an agent should look at, and for jobs where the agent processes files inside its sandbox and hands back what it produced.